The Magnitude-Conflict Convention is applied by the alts-brief skill in Anthropic's Claude for Financial Advisors plugin when two systems were pulled and return the same household at figures orders of magnitude apart. Claude is told to name the conflict and exclude the outlier's figures from every table and total rather than quoting them as evidence. The skill's check on which system is the book of record is also not one-time: if the advisor mentions another system mid-gathering, Claude asks again before merging its data in.